**I searched for a `platform_workspace_rate_limit_created` event and found nothing. How are new workspace rate limits logged?**

They are logged under `platform_workspace_rate_limit_updated`. In the Claude Compliance API feed (`GET /v1/compliance/activities`), that one activity type covers both creating a workspace rate limit and updating an existing one. Each record carries `limiter_type` (a string), `model_group` (the model group the limit applies to), `value` (a number holding the new rate limit value) and `workspace_id`. The object lists no field for the earlier value, so the record shows the limit as set by that change. Filter on `platform_workspace_rate_limit_updated` with `activity_types[]` to see new and changed limits together.